The account-admin component is the part of the Spotify Ads API plugin, listed in the Claude marketplace, that administers Spotify Ads API businesses and ad accounts. It discovers businesses and accounts, and it creates new businesses or ad accounts. It can inspect or update profile and billing fields, limited to the fields that are supported, and it lists members.